The Claude Max and Claude Ultra plans each include a fixed monthly credit for the Claude API. Max provides $100 USD a month, and Ultra provides $200 USD a month. The credit is delivered to the Claude Console organization that the subscriber has linked to the plan, where it pays for API usage in the subscriber's own applications and agents.